**Q: Can I set up the Sentry triage agent from the terminal, without going through Claude Code?**

Yes. The Sentry triage quickstart for Claude Managed Agents (`managed-agents/sentry` in anthropics/claude-quickstarts) offers the same steps by hand:

```bash
ant auth login
uv sync
./agents/setup.sh --org <org-slug> --project <project-slug>
uv run python deploy.py
uv run python run_now.py
```

Instead of `ant auth login`, you can put `ANTHROPIC_API_KEY` in `.env`. If you omit the `--org` and `--project` flags, `setup.sh` prompts you for them. `deploy.py` schedules the agent for weekday mornings at 9 AM Eastern. `run_now.py` performs a manual run: it streams the session and downloads `TRIAGE_REPORT.md` to `reports/<session_id>/`.